**What does this Claude Code message mean, and what happens next?**

```text
Request too large (max 32MB; 20.1MB of about 33.4MB is images or documents).
```

Images or documents in your conversation pushed the request body over the API's 32MB limit. In this example, they account for 20.1MB of a request of roughly 33.4MB. Claude Code responds by retrying the request with those images and documents stripped out.

This is one of the measured forms of the error, which you see only when the request went directly to the Claude API and the API rejected it. Behind a proxy, gateway, or cloud provider, Claude Code shows a general `Request too large (max 32MB)` message instead. The 32MB cap is separate from the context window.